**.NET developer here. What does a minimal setup of Claude's message thread helper look like, and are there any gotchas?**

Create the helper, then await each turn:

```csharp
client.Beta.Messages.Thread(new ThreadCreateParams { ..., Messages = [] })
await thread.Send(...)
```

Two details catch people. `Thread` is an extension method in `Anthropic.Helpers.Beta`, so that namespace must be in scope. `Messages` is also required, which means you pass `[]` when the conversation starts empty.

Check your version too: the helper ships in the C# `Anthropic` package 13.2.0 and later. Message threads are a beta feature of the Messages API that keeps the conversation on the server for a short time. The helper adds the beta header, creates the thread on the first turn and leaves `system` and `tools` out of continue requests.